Lena stacks her work: one pull request targets `main`, and a second targets her unguarded `feature/search` branch. Her monorepo has general review instructions at the root and stricter ones for `services/billing/`. She wonders whether the second pull request gets the same rules.

It does, because `main` is her default branch and it is protected. In that setup, Code Review reads `REVIEW.md` from the default branch both for a pull request that targets it and for one that targets a branch no ruleset protects. The review gets the root file, the files that the root file includes with `@` lines, and most subdirectory `REVIEW.md` files, such as `services/billing/REVIEW.md`.

The word "most" has a reason: Code Review skips a `REVIEW.md` in or below certain directories, such as `tests` or `fixtures`. Lena doesn't need a copy of the instructions on `feature/search`.